`phone:read:admin`, a classic Zoom OAuth permission, covers reading account administration data for Zoom Phone. The Classic OAuth Scopes reference in the partner-built Zoom plugin, in Anthropic's knowledge-work-plugins repository, associates it with data such as phone users, phone sites, phone roles and their members, setting templates, calling plans, billing accounts, directories, external contacts, blocked lists, alert settings, SMS campaigns and the account's Zoom Phone settings.